**Questions and answers: the writing-speed note for Claude Opus 5.6 and Claude Sonnet 5.6**

**Where is the note active?**
It is on in two places: the Claude API and cloud platforms.

**Who puts the note into the system prompt?**
The API does. It inserts a brief note into the system prompt, which is the block of instructions that a model reads before the conversation itself.

**What does the note tell the model?**
It informs Claude Opus 5.6 and Claude Sonnet 5.6 about the speed at which they write.

**Why would a model need that information?**
Anthropic's stated purpose is accuracy in time estimates. When Claude Opus 5.6 or Claude Sonnet 5.6 says how long its own work will take, the note is meant to bring that figure nearer to the time the work really requires. In Anthropic's words, the estimates "are closer to the actual time."

**Which models did Anthropic name?**
The announcement named two: Claude Opus 5.6 and Claude Sonnet 5.6.

**When and where did Anthropic announce the change?**
The announcement appeared in the changelog on claude.com, dated December 21, 2026, under the heading "Better time estimates in Claude Opus 5.6 and Claude Sonnet 5.6". Its summary line read: "Claude Opus 5.6 and Claude Sonnet 5.6 now give more realistic estimates of how long their own work will take."